The CA certificate of an MCP tunnel on Claude Platform (research preview) gates the connection: until a certificate authority (CA) certificate is registered, Anthropic does not connect to the tunnel. How it gets registered depends on the authentication method. Under programmatic access, the tunnel stack running in your network generates the CA certificate and registers it automatically. Under manual setup, you register the CA in the Claude Console yourself and supply a server certificate signed by that CA.